The `k12-lesson-plan-creation` skill works with or without the Learning Commons Knowledge Graph, a Claude connector that provides access to academic standards. In Step 0, a silent routing step called Route, the skill tells Claude to check whether the Knowledge Graph tools, such as `find_standard_statement`, are available in the conversation. The result decides which path Step 2 takes when grounding the lesson in standards. Without the connector the skill is still fully functional.